**Troubleshooting: Using Claude Where and When the Work Happens**

**Problem: A task occurs to me in the evening and I only have my phone.**
Run Claude Cowork in the cloud. With cloud operation, you can hand a task off from your phone the next time something comes to mind off-hours.

**Problem: I can't find a way to run Claude Cowork in the cloud.**
Check your plan. Running Cowork in the cloud is a beta capability, and it is offered only on eligible plans. If your plan isn't eligible, the capability is not available to you.

**Problem: I don't know whether to try Claude in Chrome or Claude in M365.**
Both are additional surfaces, meaning places where you work with Claude, and you install the one you intend to use. The Claude Academy course "Introduction to Claude Cowork" gives a simple test for choosing between them: pick the surface that aligns with where most of your real work happens. If the bulk of your day is spent in Chrome, that points to Claude in Chrome, and if it is spent in M365, that points to Claude in M365.

**Problem: I installed one of them and am unsure how to begin.**
Use it on one task. The course's exercise consists of picking the surface, installing it, and applying it to a single task.

**Problem: I finished the Cowork course and still want guidance on the other surfaces.**
Take "Claude 101". It is the companion course to "Introduction to Claude Cowork", and it teaches how to use Claude across all surfaces.